`maxTokens` in Java and PHP, `MaxTokens` in C# and Go, and `max_tokens` elsewhere all name the same request setting. For structured outputs or strict tool use on Claude Opus 5.6, it should be about twice the output expected, with thinking included in the estimate. The margin is there because a response can use more output tokens than it returns.